**I want Claude uploads to last a year. Is `expiresInSeconds(31536000L)` fine?**

*Java SDK, Files API. I multiplied out 365 days and planned to pass that to the builder.*

That value is above the ceiling. The Claude Files API accepts `expiresInSeconds`, the parameter that sets a file's lifetime from the moment of upload, only within this range:

- Minimum: 3,600 seconds (1 hour)
- Maximum: 7,776,000 seconds (90 days)

The value must be a whole number of seconds. The longest-lived expiring upload in Java therefore uses `.expiresInSeconds(7776000L)` on `FileUploadParams.builder()`, and the shortest uses `.expiresInSeconds(3600L)`. You can't stretch the lifetime later, because an expiry is fixed once the file is uploaded. Upload through `client.files()` with no beta header (SDK 2.56.0 or later), and don't treat expiry as a guaranteed-deletion control.